The value `"error"` for `thinking.block_binding.prefix_mismatch_behavior` turns a preserved-thinking prefix mismatch into an HTTP 400 from the Claude Messages API. It needs the beta header `thinking-binding-controls-2026-08-01` and matters on models that run the check, such as Claude Fable 5.2.

```json
{"thinking": {"type": "adaptive", "block_binding": {"prefix_mismatch_behavior": "error"}}}
```

If the history before a replayed thinking block changed, the error begins like this:

```text
messages.7.content.0: Invalid `signature` in `thinking` block. The block is bound to a different conversation. Remove the block, or set `thinking.block_binding.prefix_mismatch_behavior` to "drop_block".
```